**Q: I thought an MCP server had to hold an SSE stream open to ask the client for input. Our hosting can't keep long connections alive. Are we stuck?**

Not under SEP-2322, the Model Context Protocol proposal for Multi Round-Trip Requests (created 2026-02-03). In its workflow for ephemeral tools, meaning tools that accumulate no server-side state, the incomplete response with `resultType` set to `"input_required"` is normally sent as a single response rather than on an SSE stream. Sending it on an SSE stream is still legal for now, for example after progress notifications, though a future SEP may change that. If you do stream it, it must be the last message on that stream, as with a normal response. The current MCP specification is authoritative for post-finalization changes.